**Q: I've worked with agents for a while, and my first question is always about oversight. If Claude comes to me first in Claude Duet, how do I stay in control of it?**

Anthropic names three features for that purpose: decision cards, standing rules and browser handoff. They are how users of Claude Duet, Anthropic's app for busy professionals, stay in control of a proactive agent that Anthropic says keeps work moving without constant prompting. Staying in control through those three features was one of four learning topics listed for "Meet Claude Duet: Your Proactive Agent for Work," the live webinar scheduled for Dec 17, 2026, with the team that built the app.